**Q: So I tried a simple lookup question on my Claude agent team with no clock, with pressure and with a budget, and all three runs looked identical. Does this technique even do anything?**

Your test task probably had nothing to trade. The Claude Cookbook notebook "Multi-agent teams under latency pressure and budgets" compares three arms: no clock, a shared clock plus one time-matters sentence (pressure), and a clock line that carries a budget. A task where speed costs nothing looks the same in every arm, so pick work where thoroughness and speed pull against each other. Check your model as well: the Python notebook defaults to `claude-fable-5-1`, and the approach has not been fully tested on Claude Opus 5 and earlier models.